Three ways to lower Claude API spend each have a name in the Claude Cookbook guide "Cost Optimization on the Claude API." When the model finds its own context through tools, the lever is called input token management. Stopping context from compounding across multiple turns is agent-loop efficiency. Giving the model stricter constraints on what it generates goes by output token management.